A Model Context Protocol (MCP) proposal (SEP) can reach the SEP review queue without a separate approval from any Working Group, provided the Core Maintainers agree to sponsor it. Relevant Working Groups are still consulted, which is a duty of the one Core Maintainer designated to act for the group. The same person records the decision to sponsor and submits the SEP when it is ready. SEP-3398 (Release Cycle Updates, accepted 2026-10-14) names this route Core Maintainer group sponsorship.